A bid that clears eligibility, mandatory qualifications, compliance mechanics and capacity to deliver may still not be worth writing. If an incumbent holds the work and the customer is happy, the recompete is usually one to skip. An open competition can attract hundreds of bidders, whereas a set-aside pool is smaller. The share of core work versus stretch, the honest preparation hours, and the award's size relative to effort also count. The grant-rfp-writer skill in Anthropic's Small Business plugin gathers these factors under fit and odds, the final check in its go/no-go reference.